**`SDKAuth` returns `AUTHRET_JWTTOKENWRONG` on Windows**

`AUTHRET_JWTTOKENWRONG` from `SDKAuth`, the Zoom Meeting SDK method that authenticates with a JWT, means the JWT token is invalid. The Windows reference of the Zoom plugin in Anthropic's knowledge-work-plugins repository lists what to check:

1. The token was correctly generated with the SDK Key and Secret.
2. Its expiration timing, in `iat` and `exp`, is right.
3. The meeting number in the JWT matches the meeting number in the join request.